**Why doesn't the flagged message match what we logged?**

I diffed a message from a Safety Case against our own request log. A link is truncated and the thinking is gone. I thought the API returned a verbatim copy.

**Answer:** It doesn't. When you read a flagged message through the Safety Cases API (beta, part of the Compliance API), `details.content` has the stored request and response after Anthropic has altered them in these ways:

* Some URLs are shortened to just their host.
* MCP server tokens are redacted.
* Thinking blocks are removed.
* An image or a document may be swapped for resized images or a placeholder.

The truncated link and the missing thinking both fit that list, so these differences from your log are expected.